Hannah manages training for a group of junior engineers. She has been writing her own check-up questions after each study week, and she would rather use ready-made checkpoints and a visible marker of finishing.

The Claude Academy course "Claude with Amazon Bedrock" includes 8 quizzes and offers a completion badge. Seven quizzes each close a module: working with the API, prompt evaluations, prompt engineering, tool use, Retrieval Augmented Generation, features of Claude, and the Model Context Protocol (MCP). The last quiz is the final assessment, which follows the Agents module.

For scheduling, Hannah can note that the Quiz on Model Context Protocol is quiz 7 of 8 and takes about 6 minutes. It comes right after the lesson MCP review and right before Claude Code in action.